**A tool needs to write to its cache directory under my home folder, and Claude Code's Bash sandbox blocks it. Can I open up that one directory?**

Add it to `sandbox.filesystem.allowWrite` in `~/.claude/settings.json`. This example lets sandboxed commands write to two extra folders:

```json
{
  "sandbox": {
    "filesystem": {
      "allowWrite": ["~/.cache/my-tool", "/tmp/build"]
    }
  }
}
```

Pick the folders carefully. Anything you allow should stay off your `$PATH` and away from shell startup files such as `~/.bashrc`, because a command could write a program there that later runs outside the sandbox. On Linux and WSL2, create each folder before adding it to the list, or writes there fail with `Read-only file system`.